Each briefing in Anthropic's webinar series "Claude in Production: Executive Briefings" takes on a single question that an organization faces when it puts AI models and agents into production. Anthropic names four such questions: how to run the rollout with visibility into how Claude is used, how to think about cybersecurity in the new era of LLM (large language model) models, how safeguards work, and how to evaluate the newest Claude models.